Zero data retention (ZDR) eligibility does not apply to programmatic tool calling on Claude Platform. The feature lets Claude call your tools from code, and it is built on code execution containers. Data in those containers, including execution artifacts and outputs, is retained for up to 30 days. The "Not eligible" status covers requests to `/v1/messages` that use the `code_execution` tool.